Dmitri, the IT lead at a PR agency, wants to see how Claude behaves when it creates invoices and deletes time entries before anyone points it at real client records. A mistake during a trial could leave test bills among genuine ones. The Productive connector for Claude provides for this: a separate Sandbox server is available for testing without touching live data. This matters because the regular connection has Claude work with the user's live Productive data. Dmitri can run his trial requests against the Sandbox server first, and move to the live Productive workspace once he has seen how the connector handles them.